An architecture firm's archive tool sends scanned drawings to Claude, and one very large request is rejected with status 413.

That response is `request_too_large`: the request has more bytes than the endpoint allows. On the first-party Claude API, Cloudflare returns this error before the request gets to the API servers. The maximum depends on the endpoint:

| Endpoint | Largest request |
| --- | --- |
| Messages API | 128 MB |
| Token Counting API | 128 MB |
| Batch API | 256 MB |
| Files API | 500 MB |

A 200 MB request is therefore over the ceiling for the Messages API and for the Token Counting API, though it's under the Batch API and Files API figures. The developer should compare the request's size with the limit of the endpoint being called and keep it below that number. These figures are for the first-party Claude API; limits for other platforms are listed separately in the API overview.